**Q: Can't find `match` on a Claude Tag domain entry in the Rust SDK. What is it called?**

Rust names it `request_match`. A domain entry is an entry in a Bundle that allows or blocks requests to hosts, and in the Claude Tag API (a beta for Claude Enterprise organizations only) two of its field names vary by language:

- `match` is `Match` in C# and Go, and `request_match` in Rust.
- `action` is `Action` in C# and Go.

Keep the mapping in mind when you read errors. The message for `domain_already_exists` says that another Bundle Domain "has the same match and action", which for a Rust developer points to `request_match`, and for a C# or Go developer points to `Match` and `Action`.